**Reusing an existing agent for a run**

Once a versioned agent exists in Claude Managed Agents, a run can refer to it by `id` and `version` without defining it again. The run also needs a container spec, given as `environment_id`, and any uploaded files to mount, given as `resources`. The object that ties agent, environment, and files together is a session, created in Python with `client.beta.sessions.create`:

```python
session = client.beta.sessions.create(
    environment_id=env.id,
    agent={"type": "agent", "id": agent.id, "version": agent.version},
    resources=[{"type": "file", "file_id": dataset.id, "mount_path": MOUNT_PATH}],
    title="Sales analysis",
)
```